An events agency removes project channels from its Claude setup once an event ends. Its script normally turns Claude off in the channel and then removes the channel. For an organization under a restricted compliance configuration, such as zero data retention, the Claude Tag API refuses every `POST` request with `403` and `compliance_configuration_restricted`, and the developer wonders whether cleanup is blocked too.

It is not blocked. Under a restricted compliance configuration the API still accepts `DELETE` requests, and such an organization can remove a channel while Claude is on in it. The script can go straight to the removal. Other organizations can't do this: they get `400` with `slack_channel_enabled` and must turn Claude off first.

The Claude Tag API is a beta for Claude Enterprise organizations only, sent with `anthropic-beta: experimental-claude-tag-2026-10-21`.